**System card: the safety evaluation report for Claude Opus 5.5**

A system card, in the case of Claude Opus 5.5, is the document that reports the model's safety evaluations. Its address is https://www.anthropic.com/claude-opus-5-5-system-card. The card is specific to this one model version, the Opus release of September 22, 2026 whose Claude API ID is `claude-opus-5-5`. Claude Opus 5.5 is a legacy model and Claude Opus 5.6 is the current Opus model, so a reader should check that the version in the URL matches the model in use.